**Three ways to call `/discord:configure`, compared**

The user-invocable `configure` skill ships with the Discord plugin in Anthropic's claude-plugins-official repository. It covers setup and access questions such as "who can reach me," channel status checks, and the moment a user pastes a bot token. Whatever follows the command selects one of three behaviours, and the skill's listed tools are Read, Write, `Bash(ls *)` and `Bash(mkdir *)`.

| Invocation | Purpose | Effect on `~/.claude/channels/discord/.env` |
|---|---|---|
| `/discord:configure` | Status and guidance | Read to check for the token |
| `/discord:configure <token>` | Save the bot token | `DISCORD_BOT_TOKEN=` line added or updated |
| `/discord:configure clear` | Remove the bot token | That line deleted, or the whole file if it was the only line |

The bare command produces a report. It states whether the token is set, showing the first 6 characters masked when it is, and explains the DM policy in one line. It counts allowed senders and lists their display names or snowflakes (Discord IDs), counts pending pairings with their codes and display names, and gives the number of guild channels opted in.

Saving involves the most steps. The argument is trimmed of whitespace, `mkdir -p ~/.claude/channels/discord` makes sure the directory exists, and the value is written unquoted while other keys in `.env` stay intact. Since the token is a credential, `chmod 600` is applied to the file. The save ends with a confirmation followed by the no-argument report.

Clearing is the shortest path. It targets only the token's line, so any other keys in `.env` remain, and the file itself is deleted only when nothing else was in it.